**Where should Windows code run after a CLI sign-in?**

In the same environment where the sign-in took place. Take a Windows developer who installed Anthropic's `ant` CLI with `curl -fsSL https://platform.claude.com/install/ant.sh | sh` in a Linux environment on their PC and then signed in with `ant auth login` from that same shell. Their Claude API script should be launched from there too, because that is how it finds the sign-in. The Linux environment used for this setup on Windows is Windows Subsystem for Linux (WSL).